Mei is building an internal admin dashboard for a media company and wants a green or red light beside each encryption key her organization has registered with Anthropic. Her first draft had five colors for states she guessed might exist.

Two colors are enough. The Claude API's Validate External Key endpoint (`POST /v1/organizations/external_keys/{external_key_id}/validate`) has Anthropic encrypt and decrypt against the configured key in the customer's KMS (key management service), then reports a `status` with exactly two possible values:

- `"success"` means the encrypt/decrypt roundtrip worked.
- `"failure"` means the roundtrip either failed or timed out, and the `error` field carries the details.

Mei maps `"success"` to green and `"failure"` to red. Since a timeout also comes back as `"failure"`, she shows the `error` text next to the red light so that the person on duty can read what went wrong.